The quote-build skill in the Claude for Manufacturing plugin prohibits one shortcut for machine-hours ranges. Its rule reads: "A range never comes from a percentage band nobody measured." Low and high figures on the internal cost sheet must trace to something named, such as recorded work orders, two calculation paths, a spread in the cutting data table, or stated assumptions. The skill describes "±15%" with no source behind it as "an invented number with a plus-minus sign."